# Choosing a Zoom Authentication Method: A Decision Guide

The Zoom plugin, a partner-built Claude plugin kept at `partner-built/zoom-plugin` in Anthropic's knowledge-work-plugins GitHub repository, ships an Authentication Guide at `skills/rest-api/references/authentication.md`. That guide describes three ways to authenticate against Zoom APIs: User OAuth 2.0, Server-to-Server OAuth, and legacy JWT. The questions below sort a project into one of them.

**Does the application act on behalf of individual users?** If so, choose User OAuth 2.0. Its access tokens last 1 hour, and its refresh tokens last 15 years. To build the app, open the Zoom App Marketplace (marketplace.zoom.us), click **Develop** → **Build App**, and select **OAuth**. Three things then need configuring: the redirect URI(s), the required scopes, and the app information.

**Is it a backend service that needs no user interaction?** For this case the guide recommends Server-to-Server OAuth, which it lists under the use case of backend automation. Tokens last 1 hour. The path through the Marketplace starts the same way, with **Develop** → **Build App**, but the app type to select is **Server-to-Server OAuth**. Record the three credentials it provides: Account ID, Client ID and Client Secret.

**Is it an existing legacy integration?** JWT is the method the guide associates with legacy integrations. The guide marks it as deprecated and gives its token lifetime as custom.

| Situation | Method | Token lifetime |
|---|---|---|
| Acting for users | User OAuth 2.0 | 1 hour (refresh: 15 years) |
| Backend automation | Server-to-Server OAuth | 1 hour |
| Legacy integrations | JWT (deprecated) | Custom |